Meeting rooms, door badges and printer queues each have their own address on the connection between Claude and a coworking space's internal tools. The developer can't remember whether the newly issued certificate names all three.

On an MCP tunnel in Claude Enterprise, a server certificate that you issue must show each route's hostname as a `DNS:` entry, or else the wildcard for your tunnel domain. OpenSSL 3 lists the entries when run where `tls.crt` is kept:

```bash
openssl x509 -in tls.crt -noout -ext subjectAltName
```

Compare the output with the tunnel's routes. If a hostname is absent and no wildcard for the tunnel domain appears, the certificate fails the check, and a new one that passes has to be issued. Needing to add a hostname is one of the two reasons to renew a tunnel server certificate; the other is an approaching expiry date.